The health-check route of a parking-garage chatbot, written in TypeScript, lists Claude models with a beta enabled to confirm that the connection works. Its maintainer is preparing the jump to `@anthropic-ai/sdk` 1.0.0 and wonders whether that call survives.

It has to move. In the TypeScript SDK for Claude API version `2026-10-21`, neither `Anthropic.ModelRetrieveParams` nor `Anthropic.ModelListParams` has a `betas` property, so the non-beta Models methods can't be given one. The same methods exist on `client.beta.models`, which is where beta headers are now sent from:

```typescript
// Before
const page = await client.models.list({ betas: [beta] });

// After
const page = await client.beta.models.list({ betas: [beta] });
```

The argument object is unchanged. What comes back differs: the beta methods return `BetaModelInfo`, and the non-beta methods return `ModelInfo`.